**Finding the pages that Claude's searches returned**

To list the titles and links that came back while Claude searched the web, a developer can read them directly from the Messages API response. Every result carries two fields, `title` and `url`, and the results are grouped into a list for each search. A response covering three searches by the `web_search` tool would contain three of these groups. The block that holds each one is named `web_search_tool_result`.